**Q: `on-work.sh` exited with an error during my first OpenShell session. I've fixed the cause, so the queue will pick the job up again if I wait, won't it?**

It won't. In the NVIDIA OpenShell quickstart for Claude Managed Agents (`anthropics/claude-quickstarts`), `on-work.sh` is the script that runs the worker inside a session's sandbox for each claimed work item. If it exits non-zero, nothing retries that work item and the session stays stuck. Fix what the script logged, then create a new session.

One failure has a recognizable signature: an exit about 15 seconds after the `(creating)` line with `ControlSupervisorStartFailed` indicates rootless Docker. The debugging table in `CLAUDE.md`, one directory above the quickstart, has a row for that case.